Deciding what Claude can see, what it can change, and what people review was one subject Anthropic announced for a government-focused webinar; another was how security analysts can check Claude's work before anyone acts on it. Both appeared on the topic list for "Best Practices for Government: Cyber Defense and Incident Response with Claude," which Anthropic set for January 27, 2027.